**`gcloud kms keys add-iam-policy-binding` in EFS setup**

`gcloud kms keys add-iam-policy-binding` gives the key service of Enterprise Frontier Safeguards (EFS, beta) access to a platform's Cloud KMS key on Google Cloud. It runs twice for every region that the key serves, once per role. One key can serve several regions, and the service account address changes with the region: `ar-us`, `ar-eu`, or `ar-global`. This is the pair for `global`:

```bash
gcloud kms keys add-iam-policy-binding KEY \
  --project=KEY_PROJECT_ID --keyring=KEY_RING --location=LOCATION \
  --member=serviceAccount:cmek-service@pinnacle-antfort-ar-global.iam.gserviceaccount.com \
  --role=roles/cloudkms.cryptoKeyEncrypterDecrypter

gcloud kms keys add-iam-policy-binding KEY \
  --project=KEY_PROJECT_ID --keyring=KEY_RING --location=LOCATION \
  --member=serviceAccount:cmek-service@pinnacle-antfort-ar-global.iam.gserviceaccount.com \
  --role=roles/cloudkms.viewer
```